**Q: It's my first month-end close using TRES Finance, and I have no idea which report to pull. Can Claude Code point me to the right one?**

With the TRES Finance plugin for Claude Code, yes. The plugin's `tres-report-advisor` skill recommends the right TRES Finance report for a goal, and the goals it names are month-end, audit, tax and reconciliation. Its advice goes beyond the report's name: the skill also points you to the right tabs, the right columns and the export API types. Once you have exported a report as an XLSX file, the plugin's `tres-report-analyzer` skill can check it and summarize anomalies and action items.